Manual mode is the Claude Code permission mode in which you answer permission prompts yourself. Its config value is `default`, so you start it with:

```bash
claude --permission-mode default
```

In this mode, Claude Code stops and asks before most actions that edit files, run shell commands, or reach the network. The setup requires no isolation and fits sensitive work and unfamiliar code.